The QuickDesign skill's mental model for confirmation gates, the pause points in a paid generation pipeline, splits them into two forms. The `AskUserQuestion` picker tool is for "forks in the road", meaning choices between alternatives such as model or style. Plain prose pauses are for "open-ended review". Both count as confirmation gates and differ only in shape, according to `confirmation-rules.md` in the quickdesign plugin of the anthropics/claude-plugins-community repository.